**Tool runner or manual loop for the browser toolset?**

The Anthropic TypeScript SDK offers two beta ways to drive `browser_toolset_20260801`. In both, `browser` is an instance of your own driver class.

**Choose the tool runner** (`client.beta.messages.toolRunner` with `tools: [browser]`) when you want the SDK to sequence the calls. It takes a turn's browser actions in order, halts them at the first failure or refusal, and still runs any other tools from that turn. Cleanup stays with you: the runner leaves the browser open, so one instance can be reused across runs, and you call `browser.close()`.

**Choose a manual loop** when you call `client.beta.messages.create()` yourself. Pass `browser.toJSON()` in `tools`. In the reply, pick out each `tool_use` whose `toolset_name` equals `browser.toolsetName`, and answer it with `await browser.toolResult(use)`. Two duties come with this route:

- A refused or failed action is returned as a result with `is_error`. From that point your loop must not execute the remaining browser actions of the turn.
- Each skipped `tool_use` still has to receive a result.

This loop, where `message` is the reply, meets both duties:

```ts
const content = 'Not executed: an earlier action in this turn failed.';
const results: Anthropic.Beta.BetaToolResultBlockParam[] = [];
for (const use of message.content) {
  if (use.type !== 'tool_use' || use.toolset_name !== browser.toolsetName) continue;
  const { id: tool_use_id, toolset_name } = use;
  if (!results[results.length - 1]?.is_error) results.push(await browser.toolResult(use));
  else results.push({ type: 'tool_result', tool_use_id, toolset_name, is_error: true, content });
}
```

Every skipped result is itself marked `is_error: true`, so the check on the last result keeps skipping until the turn's browser calls are exhausted.